**Why some untagged posts are answered and others are not**

A new top-level post in a channel that does not tag Claude may get a response or may be left alone. That is the expected behavior of Claude Tag while the channel's **How Claude participates** setting is on its default option, **Respond automatically**. The same "sometimes" applies to a top-level message in a group DM that Claude belongs to. Channel members who want certainty can add `@Claude`, and those who want less can turn unprompted replies off.